**Since Anthropic hosts the remote M365 connector, I assume we have to hand them a client secret and they store everyone's refresh tokens?**

Neither happens. With the remote Microsoft 365 connector for Claude Desktop on 3P, Anthropic never holds your tenant's client secrets, and it never holds a user's refresh token. The refresh token, which lets the desktop app renew access without prompting the user again, stays encrypted on the user's device.

Consenting Anthropic's multi-tenant connector app into your Microsoft Entra tenant creates a service principal there with no secret exchanged. What Anthropic's service does receive is the desktop's delegated access token on each request, which it trades for a short-lived Microsoft Graph token. It keeps neither of those beyond the request.